"We already have the no-storage agreement, so the new model is included, right?" asks a product manager at a ticketing company that is about to move its event-description generator to Claude Opus 5.6.

Not necessarily. Claude Opus 5.6 is a Covered Model, and only some organizations with a legacy zero data retention (Legacy ZDR) arrangement are eligible to use it under that arrangement. The team should read these four cases in order and follow the first one that describes it:

1. It runs a platform offering Claude to its own customers.
2. It uses Claude through a cloud provider.
3. It has an Anthropic account team.
4. It has no account team.

An earlier match wins over a later one. These eligibility rules do not apply to requests that use Enterprise Frontier Safeguards (EFS, whose ZDR arrangement is in beta) or to apps that use App Attest.